**Porting note: moving automatic resuming from Python to another Anthropic SDK**

A book-drafting tool written in Python uses Resumable Messages, the Claude API beta that lets one assistant turn run across several requests by means of a resumption token. The SDK does the resuming:

```python
from anthropic import Anthropic, BetaAutoResumeMiddleware

client = Anthropic(middleware=[BetaAutoResumeMiddleware(max_resumes=3)])

with client.beta.messages.stream(
    model="claude-opus-5-6",
    max_tokens=32768,
    messages=[{"role": "user", "content": "Draft a 20,000-word handbook on beekeeping."}],
) as stream:
    response = stream.get_final_message()

print(response.stop_details)
```

Two names change in a port: the helper that is passed when the client is created, with a limit on each turn's resuming requests, and the beta messages entry point.

| Language | Helper | Entry point |
|---|---|---|
| Python | `BetaAutoResumeMiddleware` | `client.beta.messages` |
| TypeScript | `betaAutoResumeMiddleware()` | `client.beta.messages` |
| C# | `BetaAutoResumeHandler` | `client.Beta.Messages` |
| Go | `betaresumption.WithResumes()` | `client.Beta.Messages` |
| Java | `BetaAutoResumeInterceptor` | `client.beta().messages()` |
| Rust | `beta_max_resumes()` | `client.beta().messages()` |

In PHP, the entry point is `$client->beta->messages`.

The behavior carries over. For requests through that entry point, the SDK turns on Resumable Messages, adds the beta header, and delivers the output of all requests as a single response, with a stream that doesn't repeat output from before a pause. Each underlying request is billed.

If the port also changes the model, the new one has to be supported. Besides `claude-opus-5-6`, the choices are `claude-opus-5-5`, `claude-opus-5`, `claude-opus-4-8`, `claude-sonnet-5-6`, `claude-sonnet-5-5`, `claude-sonnet-5`, `claude-haiku-5-5`, `claude-fable-5-2`, `claude-fable-5-1`, `claude-fable-5`, `claude-mythos-5-2`, `claude-mythos-5-1` and `claude-mythos-5`.